Turning meeting material into a Zoom Doc starts with retrieval and ends with creation. The partner-built Zoom plugin for Claude lays this out in its zoom-mcp skill: collect the content first, then make the document. For meeting content specifically, the collecting is done with two Zoom MCP retrieval tools, `search_meetings` and `get_meeting_assets`. Once the material is in hand, the second step is a call to the Zoom Docs tool `create_file_with_content`.